On Tuesday, the agent building a food-truck ordering app chose a database layout after long deliberation. On Wednesday, a fresh run crawled the repository again and reopened the same question. The developer is tired of pasting in a recap by hand.

The memory tool's multisession software development pattern on Claude Platform addresses this. The tool gives Claude files under `/memories` that persist between sessions, and a first session fills them with a progress log, a feature checklist and a reference to any startup script.

From then on, each session has a fixed opening and closing step. It opens by reading those memory files, which restores the project state without re-exploring the code base or retracing earlier decisions. Before it ends, it updates the progress log with what was completed and what remains, so the following session has an accurate starting point.